Annelise, a data engineer, built a helper for writing incident summaries during a claude.ai conversation. Most of her day is spent in Claude Code, and she was about to copy the instructions over by hand.

That copying isn't needed. Her helper is a plugin, a package of skills, commands, and connectors, made with **Create with Claude** and saved with **Save plugin**. Once saved, it is on her account for the organization she created it in. It is therefore available in three places: her chats, Cowork, and Claude Code, where it comes as a synced plugin. The organization condition matters if Annelise belongs to more than one, because the plugin is on her account for the organization where she made it.